Having to sign in to Claude Code again after each dev container rebuild is the default behavior, and the cause is that the rebuild throws away the container's home directory. Two pieces of Claude Code state are lost with it. The auth token, session history, and user settings are kept in the directory `~/.claude`. Per-project trust, personal MCP servers, and account details are kept in `~/.claude.json`, a separate file that is not inside that directory.